**Q: Using Next.js, and a second team is on Nuxt. What does the Zoom plugin have for putting the Zoom Video SDK into those frameworks?**

For Next.js or Vue/Nuxt apps, the Zoom plugin's video-sdk/web skill, in Anthropic's knowledge-work-plugins repository, points to its framework-integrations guide, `examples/framework-integrations.md`. The guide covers three topics:

1. SSR (server-side rendering) considerations.
2. Patterns for generating the JWT on the server side. The skill describes the JWT token as a server-side generated signature and lists it as a prerequisite.
3. Using the Zoom Video SDK on the client side only.

The skill also lists official samples for both frameworks: `videosdk-nextjs-quickstart` and `videosdk-vue-nuxt-quickstart`.